A backend engineer named Tunde is writing a thin wrapper function that fetches his company's organization invitations from the Claude API. Before he fixes the function's signature, he wants the complete set of options it should pass along.

The List Invites endpoint, `GET /v1/organizations/invites`, takes six query parameters, and every one of them is optional. Three control pagination: `after_id` and `before_id` are cursors that select the page after or before a given object, and `limit` sets the page size. The other three narrow the results: `email` filters by recipient address, `roles[]` by role, and `statuses[]` by invite status.

Tunde gives his wrapper six optional arguments and adds each one to the query string only when the caller supplies it. A call with no arguments is still a valid request to the endpoint.